A country director facing a shrinking budget senses that one community needs a different kind of service, but a hunch is all he has to justify the change.

Kristy Crabtree, Global Lead of Technology for Programs at the International Rescue Committee (IRC), addressed this pressure in a Q&A with Anthropic about the IRC's pilot in Burkina Faso, where Claude was used to build offline health dashboards. She said everybody wants the whole humanitarian industry to do more with less. With funding tight everywhere, she argued, the ability to be more flexible and more responsive to what the community needs matters hugely, now more than at any other time. Her answer to the director's problem is evidence from the field: "The data allows us to make that decision, instead of a gut feeling."